**Question:** When did Sonnet 4.5 come out, and what was the pitch? I've seen it called "the best coding model" and want to know if I can quote that.

**Answer:** Claude Sonnet 4.5 launched on September 29, 2025. At launch, Anthropic described it as its best model for complex agents and coding, with the highest intelligence across most tasks.

If you quote this, attach the date. The description ranks Claude Sonnet 4.5 among Anthropic's own models as of September 2025, and later models have shipped since, including Claude Opus 4.5 on November 24, 2025, and Claude Sonnet 4.6 on February 17, 2026. An accurate wording would be: "At its September 2025 launch, Anthropic called Claude Sonnet 4.5 its best model for complex agents and coding."